**Q: I've written a plugin with a couple of skills, and the answers look decent to me. How do I tell whether the skills are really adding anything before I send it to the Claude plugin directory?**

Compare against a baseline. Run the plugin's skills on real prompts, then compare that output with what Claude produces without the plugin. Looking at the plugin's answers alone leaves out the other half of the comparison.

This test is your job, because the directory's validation and post-submission scan check only how a plugin is built and don't judge whether it helps the people who install it. In Claude Code, Anthropic's command-line coding tool, `claude plugin eval` runs the with-and-without comparison for the whole plugin. You can also measure one skill at a time.